**What does WebFetch hand back?**

*Python Agent SDK. Logging `WebFetch` results. Which keys do I get?*

Six. `bytes` is an int with the size of the fetched content. `code` is the HTTP response code as an int, and `codeText` is the matching text. `result` is a string holding either the answer to the prompt that was run on the page or the page text itself. `durationMs` counts milliseconds and covers both fetching and processing the content. `url` records the address that was fetched. The shape of the dict is:

```python
{
    "bytes": int,
    "code": int,
    "codeText": str,
    "result": str,
    "durationMs": int,
    "url": str,
}
```